**Why repository configuration carries between Claude Code surfaces**

A developer who writes a CLAUDE.md instruction file, adjusts settings, or connects a Model Context Protocol (MCP) server for a repository may wonder whether that setup applies only in the terminal. It applies just as well in VS Code, JetBrains, the Desktop app, and the Web. The reason is that these five ways of running Claude Code, called surfaces, each connect to one common Claude Code engine underneath.